Token-to-word conversion on Claude Platform depends on the tokenizer. The current tokenizer, introduced with Claude Opus 4.7, puts roughly 555k words, or 2.5M Unicode characters, into 1M tokens. Models released before Opus 4.7 fit about 750k words in the same 1M tokens. A separate rule of thumb is given for a smaller size: 200k tokens is roughly 150k words.